**Four misconceptions about Claude token counting**

Token counting is the Claude Platform feature, exposed on the Claude API as `messages/count_tokens`, that reports a message's input tokens before the message is sent. Four beliefs about it are worth correcting.

**"Every token in the count appears on my bill."** The returned number might contain tokens that Anthropic inserted automatically for system optimizations. Those system-added tokens are never charged, because billing covers only the developer's content.

**"If the Messages API accepts a request, the counter will too."** Server tools break this assumption. Web search, web fetch, code execution and tool search each cause an `invalid_request_error` at the counting endpoint, as does every other server tool apart from the advisor tool. The MCP connector produces the same error. A developer who needs token figures for a request with server tools or MCP servers sends it to the Messages API and reads the `usage` object in the response.

**"It only works on Anthropic's own API, for a few models."** All active models support token counting on the Claude API, where the feature is stable. It is stable as well on Amazon Bedrock, Claude Platform on AWS, Microsoft Foundry, and Claude Models on Google Cloud in both the Anthropic managed and Google managed forms. On bedrock-runtime, the count comes from Amazon Bedrock's `CountTokens` API.

**"It falls outside zero data retention."** Token counting is eligible for zero data retention, abbreviated ZDR. The opposite overstatement, that eligibility is unconditional, is also wrong, since restrictions apply to Covered Models.